**Q: I'm new to the Zoom Video SDK on Windows. When someone starts or stops sharing their screen, where does my code hear about it, and how should I organize the handling?**

Share events arrive in the delegate callback `onUserShareStatusChanged(IZoomVideoSDKShareHelper*, IZoomVideoSDKUser*, IZoomVideoSDKShareAction*)`. The share action is the object representing the particular share stream. The `ScreenShareManager` example in the partner-built Zoom plugin from Anthropic's knowledge-work-plugins repository first returns early if either pointer it needs is null, then reads the status and type from the action:

```cpp
if (!pShareAction || !pUser) return;

ZoomVideoSDKShareStatus status = pShareAction->getShareStatus();
ZoomVideoSDKShareType type = pShareAction->getShareType();
```

A `switch` on the status then sends each case to its own handler: `ZoomVideoSDKShareStatus_Start` to `HandleShareStart`, `ZoomVideoSDKShareStatus_Resume` to `HandleShareResume`, `ZoomVideoSDKShareStatus_Pause` to `HandleSharePause`, and `ZoomVideoSDKShareStatus_Stop` to `HandleShareStop`.